A science editor had an agent study four topics last week and now needs a piece covering eight. She wants the old notes reused and only the new material opened, without listing by hand which files to skip.

The Claude API's memory tool (`memory_20250818`) keeps the earlier notes as files under `/memories`, stored by the application running the agent. The follow-up prompt then divides the work between saved notes and fresh reading. The Claude Cookbook context engineering notebook (March 20, 2026) ends its Session 2 prompt with this instruction:

```
Use information from /memories for organisms already covered there; read source documents for any organism not yet captured.
```

In the recorded run with Session 1's storage attached, the agent viewed the saved file and read only the Drosophila, zebrafish, naked mole-rat and rhesus reviews. With an empty directory, the same wording led it to read all eight documents.